A museum's digital guide generates a write-up for each exhibit. The curators want the story of an object told as continuous narrative, yet drafts keep arriving chopped into fragments. The developer wants a way to mark which parts of the reply should read as prose.

XML format indicators suit this job when prompting current Claude models, including Claude 4.6 and later. The technique is to ask Claude to write part of its response inside an XML tag, a label in angle brackets, whose name describes the desired format. Anthropic's example instruction is:

```text
Write the prose sections of your response in <smoothly_flowing_prose_paragraphs> tags.
```

Here the tag name spells out the style: smoothly flowing paragraphs of prose. The museum developer adds that sentence to the exhibit prompt, so the narrative portions are requested inside those tags. It is one of several particularly effective ways to steer Claude's output formatting.